Where a developer submits an integration depends on what was built. Plugins and remote connectors go to the developer portal. A local MCP server made for Claude Desktop, known as a desktop extension, takes a different path into the directory. For example, someone who has written a local server and wants it to appear among the extensions in Claude Desktop uses the desktop extension submission form.